**How do I turn on outbound federation for Claude Platform on AWS, and how do I check it worked?**

Run this AWS CLI command once per AWS account:

```bash
aws iam enable-outbound-web-identity-federation
```

A response of `[ERROR] (FeatureEnabled) ... already enabled` looks like a failure, but it means the setting is already on for the account and you can move on.

To verify the setting and retrieve your account's issuer URL, run:

```bash
aws iam get-outbound-web-identity-federation-info
```

Outbound web identity federation is the STS capability that lets the Claude Platform on AWS gateway mint the JWT it forwards to Anthropic. It is disabled by default on AWS accounts.